Claude Managed Agents includes web search by default in its agent toolset, and the toolset's `web_search` entry carries the search settings. Domain filtering goes there, as `allowed_domains` (results only from these domains) or `blocked_domains` (never results from these domains). The entry accepts `user_location` as well, which localizes results to where the user is. Unlike the Messages API tool, web search on Managed Agents comes without `max_uses`, `citations` or `cache_control`.